Claude Duet, Anthropic's app in which Claude comes to the user first as a proactive agent, shapes a working day around several elements. Anthropic's description of a day with the app runs from the morning brief and the Tasks tab to one continuous message thread. The Dec 17, 2026 webinar "Meet Claude Duet" was set to show what such a day looks like.